Requests that use structured outputs or strict tools fall outside the usual recovery method for Claude Messages API streams. That method, capture-and-resume, saves the content received before an error and sends a continuation request so that the response picks up where it stopped. With structured outputs or strict tools, a continuation must not be built from the partial output. The application drops whatever arrived and sends the request again. Streams that use neither feature remain eligible for capture-and-resume.